Developer, a user role in the Claude Console, had its access widened on June 23, 2025. Up to that date the role allowed a user to open the Usage page but not the Cost page. With the update, users holding the Developer role could access the Cost page in addition to the Usage page.